**Judging whether a Claude Code slash command is usable**

Does a long-running slash command show progress, and can the user act on its results? Those are two of eight user-experience questions to ask of a Claude Code slash command. The others concern an intuitive name, a clear description in `/help`, well-documented arguments, helpful error messages, readable output formatting and good UX in edge cases. Together they form the usability checklist in `testing-strategies.md`, part of the command-development skill of the plugin-dev plugin in anthropics/claude-plugins-official.